**Same path, different types: beta calls in Go**

Two methods in Anthropic's Go SDK send POST /v1/messages, and their Go types tell them apart. The non-beta one, `client.Messages.New`, works with `anthropic.MessageNewParams` and `*anthropic.Message`. The beta one, `client.Beta.Messages.New`, works with `anthropic.BetaMessageNewParams` and `*anthropic.BetaMessage`. That `Beta` prefix on types also marks the beta services for models, message batches and agents, all of which are reached through `client.Beta`.

```go
// params:     anthropic.MessageNewParams
// betaParams: anthropic.BetaMessageNewParams
msg, err := client.Messages.New(ctx, params)              // *anthropic.Message
betaMsg, err := client.Beta.Messages.New(ctx, betaParams) // *anthropic.BetaMessage
```